The message `that repository isn't trusted yet` in Claude Code reports skipped skills. It means Claude Code found another git repository, such as a submodule or a clone inside your project, and didn't load the skills (folders with a `SKILL.md` file) that it contains. To use those skills, you trust that repository separately from your project.